To see where a Claude API Workspace's retained inference data and transcript copies are sent, and whether Anthropic's human review applies to it, include `efs-2026-10-01` in the `anthropic-beta` header. Without that value, the `BetaWorkspace` object from the beta endpoint `POST /v1/organizations/workspaces` leaves the information out. With it, `safeguards_storage` is present whether or not External Storage is enabled for the organization, whereas `human_review` and `transcripts_storage` depend on their features being enabled. The object that groups these three fields is `inference_data_privacy`.